**Pausing a Claude turn at a limit instead of ending it**

By default, a beta Messages API response that hits a limit ends there and hands back no token for continuing. A request can opt in to pausing instead, which covers four stopping points: a refusal, `pause_turn`, the server timeout and `max_tokens`. In that mode an unfinished block does not appear in `content`, and the client reads `stop_details.resumption` to learn whether a continuation token exists. The switch is the `resumption` parameter, where `"enabled"` pauses and `"disabled"` is the default.

```json
"max_tokens": 1024,
"resumption": {"type": "enabled"}
```